**I run trade shows and just found the ADITUS Evo connector for Claude. Is it basically a ticketing add-on, or does it reach further than that?**

It reaches further. Ticketing is one of five areas that the ADITUS Evo MCP connector opens to natural-language requests on the ADITUS Evo platform. The other four are event operations, attendee analytics, access control and real-time business intelligence. Natural-language access means that you phrase a request in ordinary words to an AI assistant such as Claude, and the connector, which uses the Model Context Protocol (MCP), links that assistant to the platform. So questions about attendees, entry rules or day-to-day event operations fall within its stated scope just as ticket questions do.